**`mcp_tools_enabled` in `claude_user_settings_updated`**

`mcp_tools_enabled` is one of the personal settings tracked by the Compliance API activity type `claude_user_settings_updated`, which records a user updating their personal settings. For this setting, the `previous_value` and `current_value` fields can be null or absent. They are always null when the activity's `organization_id` is null. Code that reads these activities from `GET /v1/compliance/activities` needs to handle both a null value and a missing field.